**I'm new to the Claude Messages API. I thought long chats get summarized automatically, but nothing is happening. What am I missing?**

You have to opt in. In the Messages API, threshold compaction (the beta feature that automatically summarizes older context) runs only when the request includes the `compact_20260112` strategy in `context_management.edits`. In Python:

```python
client = anthropic.Anthropic()
messages = [{"role": "user", "content": "Help me build a website"}]
response = client.beta.messages.create(
    betas=["compact-2026-01-12"],
    model="claude-opus-5-6",
    max_tokens=16000,
    messages=messages,
    context_management={"edits": [{"type": "compact_20260112"}]},
)
```

Check the size of your conversation too. By default, compaction starts at 150,000 input tokens, so with default settings a shorter chat won't be summarized even after you add the edit.